A security engineer at a game studio notices that, right after the Claude Desktop app opens, a tester can connect to a remote machine that isn't on the approved list. The list exists only in the studio's server-managed settings.

The cause is timing. After every launch, Claude Desktop has to fetch server-managed settings, and until that finishes it can allow any SSH host unless an `sshHostAllowlist`, the list of permitted hosts, is also set on the computer. The fix is to deploy the same list to each computer through Claude Code's MDM policy or managed settings file.

Claude Desktop v4.16336.0 or later also checks hosts against a copy of the server-managed list from an earlier fetch, provided it has one under 30 days old. The engineer shouldn't count on that copy as the control, since users can delete or edit it.